**Managing what a workspace accumulates**

Over time a Claude Managed Agents workspace collects agents, environments, sessions, vaults and credentials. All five kinds can be managed through one common pattern, so what works for agents carries over. To see which agents exist, the Python SDK offers a call whose results arrive in `.data`; to inspect one, another call takes its ID and exposes its `name` and `version`. Those are list and retrieve. Update and archive complete the shared set, while delete is available only for some resources.

```python
# client = Anthropic(); agent was created earlier
page = client.beta.agents.list(limit=5)
print(len(page.data))
one = client.beta.agents.retrieve(agent.id)
print(one.name, one.version)
```